A team that wants its Claude Managed Agents setup under version control can store the resources as files in its repository. This covers agents, environments, and other Claude Managed Agents resources. The tool for this resources-as-code workflow is the `ant` CLI, Claude Platform's command-line interface, and the specific command is `ant apply`. After an agent and an environment exist, further `ant` commands can drive a session with them from the shell.